An API spec can look elegant on paper and still break down on the first attempt to build against it, argues Jess Yan in her claude.com article "Product development in the agentic era." Her answer, as product manager for Claude Managed Agents, is to prototype early. An afternoon is enough, she reports, to go from a sketched agent written against pre-production Managed Agents API specs to a real end-to-end prototype, and the tool she uses for this is Claude Code.